**Comparison: cursor handling in computer use and in the Browser Automation Demo**

Anthropic's claude-quickstarts repository contains a computer use demo, which gives Claude general desktop control for any application, and a Browser Automation Demo (the `browser-use-demo` folder), which focuses exclusively on browser tasks through Playwright. The two share many actions, but they treat the mouse cursor differently.

*Reading the cursor's location.* Computer use has `cursor_position`, a desktop-level action that gets the current (x, y) pixel coordinate of the cursor. The Browser Automation Demo does not include it.

*Choosing a target.* The browser demo lets click actions such as `left_click` accept either a `coordinate` or a `ref`. A `ref` is an identifier that the demo's JavaScript utilities generate for a page element, and the `read_page` action returns the DOM tree with these refs. The demo's README gives this as the reason for the omission: `cursor_position` is less relevant for browser automation, since `ref` provides reliable element-based targeting and so replaces the need to track the cursor. The README also says that targeting by `ref` works across different screen sizes and layouts, whereas pixel coordinates break when windows resize.

*Moving without clicking.* Tooltips and dropdowns can depend on the cursor resting over an element. For this the browser demo has `hover`, which moves the cursor without a click. According to the README, `hover` offers functionality similar to `mouse_move` when the goal is to trigger a hover state.

A developer coming from computer use therefore loses the coordinate readout in the browser demo, gains element references, and uses `hover` for hover states.